**How to install and use the math-olympiad plugin in Claude Code**

These steps set up math-olympiad, a competition math solver with adversarial verification. It is a plugin for Claude Code, distributed through Anthropic's `claude-plugins-official` marketplace and kept in `plugins/math-olympiad` in the anthropics/claude-plugins-official repository on GitHub.

**Step 1: Install it.** Run this command, in which the part before the `@` names the plugin and the part after it names the marketplace:

```
/plugin install math-olympiad@claude-plugins-official
```

The repository's main README warns users to make sure that they trust a plugin before installing, updating or using it.

**Step 2: Pose a problem.** Write a prompt in the following shape, replacing `[statement]` with the text of the problem:

```
> Solve this IMO problem: [statement]
```

IMO stands for the International Mathematical Olympiad. The plugin's skill triggers automatically on certain terms, among them "IMO", "Putnam", "olympiad" and "verify this proof". The plugin's README ends that list with "etc.", so these four are examples and not the full set. The sample prompt above contains "IMO", one of the listed triggers.

**Step 3: Collect the write-up.** The plugin has a presentation pass, a stage that produces clean LaTeX/PDF output. That stage comes after verification passes, so the typeset document follows a successful check of the proof and does not precede it.